**Test plan: detecting deferred tool calls in Claude API responses (Python)**

A mixed turn is one in which Claude calls a server tool (run by the API) together with a client tool (run by your code). The API defers the server tool and adds no flag for it, so the logic that finds it deserves tests. This helper works on response JSON:

```python
def pending_ids(content):
    answered = {b["tool_use_id"] for b in content if "tool_use_id" in b}
    return [
        b["id"] for b in content
        if b["type"] in ("server_tool_use", "mcp_tool_use")
        and b["id"] not in answered
    ]
```

**Fixture**

```json
{
  "stop_reason": "tool_use",
  "content": [
    {"type": "text", "text": "I'll fetch the article and check your system at the same time."},
    {"type": "server_tool_use", "id": "srvtoolu_01HxbWnMRmbWyMfUtJKC45rA",
     "name": "web_fetch", "input": {"url": "https://example.com/article"}},
    {"type": "tool_use", "id": "toolu_01PjgRJLbXrXEMZwDNYLnBqk",
     "name": "run_command", "input": {"command": "uname -a"}}
  ]
}
```

**Cases**

1. *Pending call.* The fixture yields only `srvtoolu_01HxbWnMRmbWyMfUtJKC45rA`, since no result block matches it.
2. *Finished call.* When a server call's result block sits in the same response, the helper omits it. That call is complete and requires no action.
3. *MCP connector.* An `mcp_tool_use` block beside a client call can likewise lack a result, and the helper must report it as unfinished.
4. *Reply shape.* The follow-up user message holds only `tool_result` blocks, one for each client `tool_use` block. For this fixture that is a single block with `tool_use_id` `toolu_01PjgRJLbXrXEMZwDNYLnBqk`. The `srvtoolu_` call gets none.
5. *Next response.* The API attaches the results to the still-open assistant turn, runs the deferred tool and lets Claude continue. For a server tool that Claude called directly, assert that the first block is the result for the earlier `id` (here `web_fetch_tool_result`), followed by new content and a fresh `stop_reason`.